**Zero data retention and the text editor tool**

*Text editor tool + zero data retention: eligible on any model, no caveats?*

Eligible, with one caveat: restrictions apply to Covered Models. The eligibility for zero data retention (ZDR) therefore isn't unconditional across models, even though Claude's text editor tool is available on every model.

The applicable endpoint is `/v1/messages` with the `text_editor` tool. It is a client-side tool run in your environment, meaning that your application handles commands such as `view`, `str_replace`, `create` and `insert` and sends the outcome back to Claude as a `tool_result`.